Before each release, the makers of a digital board game want an automated pass that flags anything questionable in the scoring code, even faint suspicions. Their one-line instruction, "review this carefully," says nothing about whether doubtful or minor items belong in the report.

For code review on Claude Sonnet 5, the recommended prompt language for coverage, meaning surfacing every finding before any filtering, is:

```text
Report every issue you find, including ones you are uncertain about or consider low-severity. Do not filter for importance or confidence at this stage - a separate verification step will do that. Your goal here is coverage: it is better to surface a finding that later gets filtered out than to silently drop a real bug. For each finding, include your confidence level and an estimated severity so a downstream filter can rank them.
```

This wording matters because Claude Sonnet 5 might otherwise honor a stated bar and omit bugs it has identified. The final sentence gives the studio a confidence and a severity on each finding, so a later filter can rank the list.